Someone who manages Claude Code's installation location by hand may want to silence the installation warnings. That is the one case in which the environment variable `DISABLE_INSTALLATION_CHECKS` should be set to `1`. Leave it alone otherwise, since turning the warnings off can hide problems with standard installations. The entry in a `settings.json` file is:

```json
{
  "env": {
    "DISABLE_INSTALLATION_CHECKS": "1"
  }
}
```